Users of Claude Desktop on third-party (3P) should save the designs and decks they still need as exported files before their organization changes over to Claude Enterprise. Those artifacts don't carry over, and neither do design systems (brand folders that Claude follows) that a user added on the computer. The original designs and decks remain on the computer, but the migration to Claude Enterprise doesn't include them.